**`claude attach <id|name>`**

`claude attach` connects the terminal you are in to a Claude Code background session. The argument is the session's ID, as in the example below, or a name. Giving part of a running session's name in place of the ID requires Claude Code v2.1.290 or later.

```bash
claude attach 7c5dcf5d
```

In this command, `7c5dcf5d` is the ID of the background session.